**Why a plugin is already installed, waiting, or absent**

A Claude for Government user opening Claude Desktop may notice a plugin (a package of capabilities such as skills or hooks) that they never added. Administrators can cause this by setting the plugin to install automatically. Another plugin may sit uninstalled, which happens when administrators offer it for the user to choose; it remains on offer until the user installs it. If an expected plugin doesn't appear at all, the question goes to the organization's owner.